Claude's context window is the amount of information Claude can work with in a single chat, and its size for a plan is fixed: users can't increase it. They can make better use of the available space, and of their usage limits, in six ways. These are using projects, shortening project instructions, removing unused project files, turning thinking off on models that offer a thinking toggle, lowering the effort level, and turning off tools that a conversation doesn't need.